Event deltas in Claude Managed Agents (beta) are a best-effort preview of the agent's response text, streamed while the model is still generating. When the server is under load, it might shed the deltas for a given event. The client then holds a contiguous prefix of the text and gets no more `event_delta` events for that event. The buffered `agent.message`, emitted after the model request completes, still arrives with the full text. Treat that buffered event as the record, and never treat the accumulated preview as final.